**Covering errors, boundaries and odd inputs**

Error conditions, boundary values and unexpected inputs are cases that developers often overlook when writing tests. Suggestions for all three can come from an analysis of the code paths involved. To get them and raise your coverage, ask Claude Code to point out the edge cases you may have missed, and it can propose tests for those situations.